Fantasy football rankings are computed by a script that Claude writes, and the script fetches player statistics through the league's own function. The developer answers one fetch, expects the finished ranking, and receives another fetch request instead.

With programmatic tool calling on the Claude API, this is expected. The client `tool_use` block comes from code running in the `code_execution` tool rather than from Claude directly, and its `caller` field names the `code_execution` block that made the call. That code has already started and is paused until `tool_result` blocks arrive, which resume it. Reply with a user message containing only `tool_result` blocks, one per client call, and pass back the `id` from the response's `container` field. The `code_execution` block's own result arrives once the code completes, which can take more than one round of tool results.